**Telling the MCP tunnel stack which tunnel and images to use**

To say which tunnel a Claude Enterprise MCP tunnel stack serves and which images Docker Compose runs, an engineer creates a directory with `mkdir -p mcp-tunnel/config && cd mcp-tunnel` and records four settings there. An ID such as `tnl_01...` goes in `TUNNEL_ID`, and a domain such as `abc123.tunnel.anthropic.com` goes in `TUNNEL_DOMAIN`. The proxy address `us-docker.pkg.dev/anthropic-public-registry/images/tunnel-gateway@<gateway-digest>` becomes `PROXY_IMAGE`, and `us-docker.pkg.dev/anthropic-public-registry/images/tunnel-client@<client-digest>` becomes `TUNNEL_CLIENT_IMAGE`. All four lines belong in the file named `.env`.